Email List Growth - Automations.app handles both writing and measurement, according to its listing in the Claude marketplace. On the writing side, it drafts signup copy and welcome emails. On the measurement side, it A/B tests offers, meaning it compares versions against each other, and it measures confirmed subscribers. These tasks belong to its 16 skills for email list growth.